**Q: I'm new to webhooks. My handler only runs on my laptop right now, so how is Zoom supposed to reach it while I'm developing?**

Expose it with ngrok. For local development, the webhooks subscriptions reference in the Zoom plugin (`partner-built/zoom-plugin` in Anthropic's knowledge-work-plugins repository) recommends using ngrok to expose your local endpoint, and its example command is:

```bash
ngrok http 3000
```

This step matters because the same reference says a subscription's `notification_endpoint_url`, the address where Zoom sends events, is an HTTPS endpoint that must be publicly accessible. ngrok is the tool the plugin names for making a locally running handler reachable during testing.